Adding usage credits to a Claude Console organization follows a set order. First, you fill out additional information about your organization and your use case. Next, you enter your payment details and fund the account. The credits go to the organization's balance, which is what allows the organization to use the Claude API and Workbench.